**We want to try Claude Desktop with Claude for Government on one or two laptops before involving the device management team. Is there a manual way?**

Yes, configure a single machine. An administrator installs Claude Desktop on the device and enters the bootstrap address in the app's built-in configuration window. The bootstrap address is the URL that tells the app where to reach Claude for Government. This option suits two cases: confirming that the app works on a representative device before a wider rollout, and setting up a small group of devices, where the administrator repeats the steps on each one.

Be aware that on a device set up this way, the user can still sign in to claude.ai. The claude.ai sign-in option is hidden on managed devices, where a configuration profile delivers the address.